**The credential lookup chain in the Ruby and PHP SDKs for Claude**

When a client is built with no credential argument, the Anthropic Ruby and PHP SDK releases for API version `2026-10-21` walk the same chain and stop at the first source they find:

1. `ANTHROPIC_API_KEY`
2. `ANTHROPIC_AUTH_TOKEN`
3. the profile named by `ANTHROPIC_PROFILE`
4. the workload identity federation variables
5. the active profile on disk

The two SDKs arrived at this chain from different starting points.

**Ruby kept its order and changed its treatment of empty values.** An empty `ANTHROPIC_API_KEY` or `ANTHROPIC_AUTH_TOKEN` now counts as unset. Previously, an empty key hid the token and every later source.

**PHP v1 reordered the tail.** Federation variables used to come after the active profile and now come before it. The active profile is whichever one the `active_config` file names, falling back to `default`; earlier versions used no profile when that file was absent. PHP also stopped skipping a bad step 3: if `ANTHROPIC_PROFILE` points to a missing or invalid profile, `new Client()` throws `Anthropic\Core\Exceptions\AnthropicException`.

**The chain is bypassed once an argument is given.** In Ruby, the credential arguments of `Anthropic::Client.new` are `api_key:`, `auth_token:`, `credentials:`, and `config:`. One of them is used with no fallback to the environment or disk, and `nil` counts as not passed. Two or more raise `ArgumentError`, which earlier versions raised only for `credentials:` together with `config:`.

```ruby
# ArgumentError, "Pass at most one of `api_key:`, `auth_token:`, `credentials:`, or `config:`. Received `api_key:`, `auth_token:`."
Anthropic::Client.new(api_key: api_key, auth_token: auth_token)

# Accepted
Anthropic::Client.new(api_key: api_key)
```

These Ruby rules cover `Anthropic::Client`; the platform clients keep rules of their own.